Kenji's note-taking bot enters Zoom calls without trouble, but he has not worked out when it is allowed to start pulling sound and pictures.

The quick start in the meeting-sdk/linux skill of the partner-built Zoom plugin (anthropics/knowledge-work-plugins on GitHub) sets the order for the Zoom Meeting SDK for Linux. Raw data access begins in the `onMeetingStatusChanged` callback once the status is `MEETING_STATUS_INMEETING`:

```cpp
void onMeetingStatusChanged(MeetingStatus status, int iResult) {
    if (status == MEETING_STATUS_INMEETING) {
        auto* record_ctrl = meeting_service->GetMeetingRecordingController();

        if (record_ctrl->CanStartRawRecording() == SDKERR_SUCCESS) {
            record_ctrl->StartRawRecording();
            // subscribe to audio and video here
        }
    }
}
```

The bot first gets the recording controller from the meeting service. It calls `StartRawRecording()` only if `CanStartRawRecording()` returns `SDKERR_SUCCESS`. That call enables raw data access, so Kenji places his audio and video subscriptions after it. The skill notes that the Meeting SDK requires explicit permission, such as host or co-host status or a recording token.